**Q: I'm sketching a few MCP App ideas for Claude: a shared planning board, a map, a live preview of a draft. Which of these make sense next to the chat rather than inside it?**

All three fit the side panel, the display mode that keeps an MCP App open beside the Claude conversation on web and desktop. It suits three kinds of content:

- Documents, boards, and maps that Claude and the user work on jointly, which covers your planning board and your map
- Results the user keeps looking at while asking follow-up questions
- Editors and previews that change as the conversation continues, like your draft preview

One caveat applies to every idea on the list: the side panel isn't offered in every organization or conversation.